**Q: Doesn't every session that hits `--kill-session-after-min` get killed and counted as interrupted? That's how I remember our Claude Code self-hosted runners working.**

That was the behavior before v2.1.260. On those versions, the Claude Code self-hosted runner terminated every session that reached its `--kill-session-after-min` limit and recorded it in the `sessions_interrupted_total` Prometheus counter.

From v2.1.260 on, the outcome depends on what happens at the limit. A session that the runner releases there counts as a clean handback and increments `sessions_completed_total`. A session that is still on the runner when the `SELF_HOSTED_RUNNER_MAX_LIFETIME_GRACE_MS` grace window after the limit ends is terminated and increments `sessions_interrupted_total`. Keep the runner version in mind when you compare older and newer data. Self-hosted environments are in public beta on Team and Enterprise plans.